There are two ways to act on a suggested fix in Claude Security (beta, Claude Enterprise): paste a copied prompt into one's own Claude Code, or run the fix in the cloud. The second route becomes available once the organization enables Claude Code in the cloud, which Claude Security otherwise treats as optional, apart from GitHub Enterprise Server instances, which need that connection in place already. A team that adopted Claude Code in the cloud earlier starts with most setup steps complete.